The Preferences section of CLAUDE.md is where the memory-management skill in Anthropic's productivity plugin (anthropics/knowledge-work-plugins) has Claude record a user's preferences. All preferences live there. The skill splits memory into two tiers, CLAUDE.md as short working memory and the `memory/` directory as full storage, but preferences have no counterpart in `memory/`. The skill's sample entries include "25-min meetings with buffers" and "No meetings Friday afternoons."